Someone adapting the Claude Cookbook's MongoDB Atlas fraud-review agent to their own project needs a Claude Managed Agent that has a model, a system prompt and custom tools. The notebook's tag `metadata={"anthropic_cookbook": "claude-cookbooks/cma-with-mongodb-atlas"}` can be dropped safely, since its sole purpose is to tell Anthropic the agent's cookbook of origin. What remains is a four-argument Python SDK call to the beta method `client.beta.agents.create`, where `TOOLS` is the list of `"type": "custom"` tool definitions:

```python
agent = client.beta.agents.create(
    name="MongoDB Atlas fraud reviewer", model=MODEL, system=SYSTEM, tools=TOOLS
)
```